Will a too-large picture be shrunk or refused by the Claude Messages API? Within the API's request limits, an ordinary image block is shrunk to fit the model. Past those limits nothing is resized, and a validation error comes back. Tool-result screenshots and zoom images for the computer use and browser use toolsets are never shrunk automatically. A developer who prefers refusal to silent shrinking for a particular image, such as a chart whose coordinates must match exactly, can request it with the `oversized_image` setting in that block's `transformations` field:

```json
"transformations": { "oversized_image": "error" }
```